Prompt caching in the Claude API stores a request's prefix in three ordered levels: `tools` first, `system` second and `messages` third. Invalidation only flows forward. When something changes at one level, the cached content for that level is lost, together with every level that comes after it. Because `tools` sits at the very front, modifying any tool definition invalidates the entire cache, meaning the tools, system and messages levels are all lost on that request.